Network components belong on the checklist when the console of a self-hosted Claude Managed Agents server offers no risk detection. Any proxy between the caller and the server can hide the feature. Go through the proxy configurations one at a time, and confirm two things in each: that the caller's `Authorization` header is passed on, and that the path `/cma-server/console/features` is forwarded.